**What an MCP Server Card contains**

An MCP Server Card, as described in SEP-2127 (Final, Extensions Track, created 2026-01-21), is a static metadata document about a remote Model Context Protocol (MCP) server. It has three parts:

- Identity: `name`, `version` and `description`, plus optional `title`, `icons`, `repository` and `websiteUrl`.
- Remote transport endpoints: URLs, headers, variable templates and supported protocol versions.
- Optional namespaced `_meta` data.

The card exists so that clients can discover and connect to servers without prior knowledge that they exist.